**Do retries add extra entries to the activity record?**

*My script read Security posture through the Compliance API, got two 503 errors, then succeeded on the third try. How many activities did that create?*

Three, provided every attempt qualified. A request to `GET /v1/compliance/organizations/{organization_id}/security_posture` records one `compliance_api_accessed` activity whether it succeeds or fails, so failed attempts count like the successful one. To qualify, a request must pass the key check, the scope check and the version check, and it must carry no query parameter. This holds for a key for the parent organization and for a key for a single organization on Claude Enterprise. When you compare activity counts with your job runs, count attempts.